Why do the results of two quick tools fail to reach Claude Fable 5 when it requested them together with a long build? With ordinary tool results on the Messages API, no result gets to Claude before the slow tool has returned, so it can neither do other work nor reply to a waiting user during those minutes. The way out is for the application to respond to the build call straight away and deliver the outcome in a later message. Select models support this through async tools.